**Was Opus 4.6 the first Opus model Notion put into Notion Agent? And if so, why that one?**

It was, according to Sarah Sachs, AI Lead Engineer at Notion, who is quoted in Anthropic's Notion case study. She said Notion found that Opus 4.6 "excels at interpreting what users actually want, producing shareable content on the first try." Sachs then named three further factors: its speed, its token efficiency and its "surprisingly low cost." Taken together with the output quality, she said, these made it "the first time we're making Opus available in Notion Agent."